**Speed, model and region errors that lead to fast mode**

Messages in Claude Code about standard speed, the `speed` parameter or a Vertex region all trace to one feature. On Agent Platform the region matters, which produces `Fast mode needs Vertex region`. The model matters too: ``'claude-opus-4-8' does not support the `speed` parameter`` names a model that rejects that parameter. Two messages connected with Opus 5.6 are `Staying on <model> for fast mode` and `<model> runs at standard speed · /fast switches to <model>`, the second of which names the `/fast` command. The feature to look into for all four is fast mode.